**Fetched content: PDF or plain text**

Material retrieved by the web fetch tool in the beta Claude Messages API comes back in one of two formats. A PDF is marked by `media_type: "application/pdf"` together with `type: "base64"`; plain text is marked by `media_type: "text/plain"` together with `type: "text"`. Whichever arrives, the payload is in a string called `data`. These values make up the `source` of the `document` block within a `web_fetch_result`. That block's other fields, `title` and `citations`, are both nullable, and `false` is the default for `citations.enabled`.